**Is there a cheaper pattern for Q&A over a fixed document set with Claude Managed Agents? The same corpus gets queried all day.**

Yes, and Anthropic has a quickstart for it. The knowledge wiki quickstart for Claude Managed Agents (beta) works in two phases. First it distills the document corpus into a knowledge wiki, a step that happens once. After that, repeated questions are answered from the wiki, at a fraction of the cost.

The pattern targets your situation: many questions asked against one body of documents. You'll find the code in the `anthropics/claude-quickstarts` GitHub repository, in the `managed-agents/knowledge-wiki` folder, next to the chat app quickstarts for Vercel's Chat SDK, assistant-ui and CopilotKit.